"What fraction of this investigation did the human still have to do?" is a question about the quality of Claude's triage inside a single incident, and answering it is partly judgment that begins as vibes. Anthropic's On-Call Kit concedes that its weekly measures, namely on-call health, the rubber-stamp fraction and the "bad change escaped" counter, leave this gap, though teams keep tracking them each week anyway. A team that needs a number uses the replay protocol in `eval/replay.md`, which re-runs triage on resolved incidents and grades the results.